**Questions an estimator might ask about `rfq-to-quote`**

*What does the skill prepare for me?*
In the Claude for Manufacturing plugin, `rfq-to-quote` reads the customer's drawing, builds an internal model of the part and drafts a geometry estimate from that model. According to the plugin's `shared/approval-gates.md`, you confirm it at Gate 3 of Chain 1, and no hour is derived until you have. A gate is a step where the chain waits for a person.

*Where does Gate 3 sit among the other sign-offs?*
It is the third of four. Questions come at step 4, the bid/no-bid decision at step 5, the design at step 8 and release at step 11, so the design confirmation happens at step 8.

*One of my lines is a repeat part with no model. Does it skip the gate?*
No. A line that has no model passes the same gate, on its operation list and its tolerance reading.

*What exactly am I agreeing to when I say yes?*
Five things, each as it was shown to you. The first is the model itself, identified by its document reference or by the hand-entered feature list. The second is the tolerances as they were read. The third is the datum assumptions, the reference features taken for the part, with every inferred datum named. The fourth is the operation list. The fifth is the set of answers given to the questions that the model raised.

*Does my yes reach any further than that?*
It covers what was shown at Gate 3 and only that.